Two mechanics share one workshop computer at a bike repair shop. One opens the page that lets Claude reach her account in the shop's job ticket software. Before she presses allow, her colleague logs in as himself in another tab. The software's developer wants to be sure whose account connects.

Signing in with Claude from a connector, currently in beta, calls for a check on this permission screen. The authorization server puts the ID of the displayed account in the allow form. When the form arrives, it compares that ID with the account logged in to this browser's session and continues only if they match. On a mismatch, as in the workshop, the server either shows its login page or shows the permission screen again for the account that is now logged in. The account on the screen is then the one that connects.